**Worked example: preparing a renewal with /vendor-check**

Suppose an in-house lawyer is preparing to renew a vendor and uses the vendor-check skill from Anthropic's Legal Productivity Plugin. The lawyer types:

```
/vendor-check AWS
```

Had the name been omitted, the skill would have told Claude to ask which vendor to check. Here the name is an abbreviation, one of the variations the skill names explicitly ("AWS" vs. "Amazon Web Services"), alongside legal versus trade names ("Alphabet Inc." vs. "Google") and parent/subsidiary links. An ambiguous name prompts a clarifying question, and a vendor group prompts the question of whether to check a specific entity or the whole group.

After searching, Claude is to describe each agreement found by its type, its status (Active, Expired, In Negotiation, Pending Signature), effective and expiration dates, auto-renewal (yes or no, with renewal term and notice period), key terms (liability cap, governing law, termination provisions) and amendments or addenda.

Coverage is then summarized against this template, where NDA is a non-disclosure agreement, MSA a master services agreement, DPA a data processing agreement, SOW a statement of work and SLA a service level agreement:

```
## Agreement Coverage

[CHECK] NDA -- [status]
[CHECK/MISSING] MSA -- [status or "Not found"]
[CHECK/MISSING] DPA -- [status or "Not found"]
[CHECK/MISSING] SOW(s) -- [status or "Not found"]
[CHECK/MISSING] SLA -- [status or "Not found"]
[CHECK/MISSING] Insurance Certificate -- [status or "Not found"]
```

Gaps are flagged according to the relationship type; the skill's own example is an MSA without a DPA when the vendor handles personal data.

For the renewal, two further instructions matter. An agreement expiring within 90 days is to be highlighted prominently, and an expired one is to be flagged if obligations such as confidentiality or indemnification may survive.